# Worked example: a teammate leaves and their Claude Tag routines remain

Priya is leaving the company. Over the past year she set up two routines, which are standing jobs that Claude Tag runs in Slack. One is a Friday rollup in #data-eng. The other is a morning summary that she created in her one-to-one direct message with Claude. On her last day she is removed from the Claude organization and her Slack account is deactivated.

**The Friday rollup carries on.** A channel's routines survive all three kinds of departure: the creator leaving the channel, being removed from the Claude organization, or having their Slack account deactivated.

**The morning summary stops.** It belonged to Priya's account because she made it in a one-to-one DM, and such routines are turned off when the person is removed from the Claude organization.

A week later, Marco wants to know what is still running. He replies under the latest rollup and asks Claude which routines are set up. Because he asked in ordinary words inside a thread, Claude lists that thread's routines first and may skip the remainder. He could ask for "every routine in this channel", but he uses the command, which covers the channel no matter where it is sent:

```text
@Claude !scheduled
```

The team decides that the rollup is no longer useful. Marco didn't create it, and that doesn't matter, since anyone in the channel can list, reschedule, pause, stop or replace its routines. He sends:

```text
@Claude disable the Friday rollup
```